Sofia, a QA engineer, is puzzled. Yesterday she pressed `Esc` on Claude Code's list of background sessions and landed at her shell prompt. Today the same key dropped her into a conversation she had been having a moment earlier.

The list is agent view, a research-preview feature of Claude Code, and `Esc` depends on how it was opened. Ordinarily, as when Sofia runs `claude agents` from the shell, `Esc` returns to the shell. Today she was inside a regular session and pressed `←` on an empty prompt, which sent that session to the background and opened agent view. In that case `Esc` returns to that conversation instead.

Either way, her background sessions keep running while she is away. The shortcuts may change while the feature is in preview.